**How do I fetch one compliance review notice by its ID with the Anthropic Rust SDK? I expected a `retrieve` method like most resources have.**

Notices don't have one. In the Anthropic Rust SDK (anthropic-sdk-rust), the beta group `client.beta().compliance().review().notices()` contains exactly one method, `list(NoticeListParams)`. It sends `GET /v1/compliance/review/notices`, and awaiting it returns `Page<BetaComplianceReviewNotice>`.

```rust
// params is a NoticeListParams
client.beta().compliance().review().notices().list(params).await
```

Listing is therefore the only way that this group reads compliance review notices. The neighbouring groups differ, which may be where your expectation came from: `client.beta().compliance().review().cases()` has both `retrieve` and `list`, and `client.beta().compliance().review().items()` has `retrieve` alone.